Trimming or rewording old turns before resending a conversation has a cost on the current Haiku: the replayed thinking blocks are invalidated. This rule is called preserved thinking, it applies to Claude Haiku 5.5, and it breaks Claude Haiku 4.5 code that edits history. A separate default decides what developers can read. Responses from Claude Haiku 5.5 contain no thinking text until the request asks for summaries with `display: "summarized"`.